An instructional coach reviewing tiered reading materials wonders which choices get made when a teacher gives no instructions about them. Will only part of the lesson be adapted? Will struggling readers get an easier passage?

The ELA reference of `k12-lesson-differentiation`, one of Anthropic's skills included with Claude for Teachers, lists the defaults that Claude applies silently when nothing is specified. The tiers are below, at and above grade level. The scope is the full lesson, meaning all phases plus the exit ticket, the end-of-lesson check of readiness. The text is the same grade-level text across all tiers and is never substituted. That last default agrees with rule R6 of the same reference, which says the text students read should not differ between tiers and that only the supports differ where pedagogically possible.